Dmitri, a DevOps engineer, habitually drops helper programs into a folder named `bin` at the root of every project, and he did the same in his team's Claude plugin. Now the support staff, who work in claude.ai and Cowork, can't install it.

That folder is the cause. A top-level `bin/` directory in a plugin folder stops claude.ai and Cowork from installing the plugin at all. This is stricter than how ordinary chat treats components such as agents and hooks, which it skips without an error. With `bin/` present, the whole install is blocked, skills included.

Dmitri needs to remove the top-level `bin/` directory before sharing the plugin with those users. Code that supports a skill has its own place: a `scripts/` folder next to that skill's `SKILL.md`, referred to by a path under `${CLAUDE_SKILL_DIR}`, for example `python3 ${CLAUDE_SKILL_DIR}/scripts/total.py receipts.csv`.